An expense auditing product returns thousands of line items per employee. Its developer wants Claude to run all the lookups in a script and worries that those bulky results will be billed as tokens, or that the capability has a separate price.

Programmatic tool calling on the Claude API, where Claude calls tools from code in a code execution container (`code_execution_20260120` or later), is priced the same as code execution. Results that the developer's tools return to programmatic calls are left out of input and output token usage. What counts is the final code execution result and Claude's response.

If the script reads line items for 20 employees and prints three names that exceeded their limits, the line items add nothing to token usage. The printed output and the answer that Claude writes from it do count.